**`group`, `group_type`, `include_inherited` and `source` on rate limits (Ruby SDK)**

`group`, which carries a `display_name`, was added to rate limits in version 1.72.0 of the Anthropic Ruby SDK, released on 2026-09-18. That release deprecated `group_type` at the same time. A second rate limit change followed in version 1.74.0 on 2026-09-28, when workspace rate limits gained two more names, `include_inherited` and `source`.